Streaming and automatic parsing of structured output do not come together in the Anthropic PHP SDK. `MessageAccumulator` rebuilds the complete Claude message from a stream, with parsed tool input, stop reason and usage, yet it does not turn structured output into an object. Code written for streams should decode the text block itself, for instance with `Person::fromArray(json_decode($block->text, true))` when `Person` is a `StructuredOutputModel`. The call to avoid relying on is `parsedOutput()`, which is `null` on any accumulated message.